Someone searching Claude Code's commands for a way to start Claude Docs will not find one, because the feature comes in through a claude.ai connector instead. To confirm the connection, type `/mcp` at the Claude Code prompt and read the list it prints. A connected Claude Docs appears there with the label `claude.ai Claude Docs`.